**README for a demo folder: the same interleaved-thinking request from the shell and from Python**

This folder sends one Claude API request two ways. Both use manual extended thinking, the legacy mode with a `budget_tokens` target, and switch on interleaved thinking (thinking between tool calls) through a beta header. Adaptive thinking would interleave with no header at all, so these scripts matter only for manual mode.

**Shell, with the `ant` CLI**

```bash
ant beta:messages create --beta interleaved-thinking-2025-05-14 <<'YAML'
model: claude-sonnet-4-6
max_tokens: 16000
thinking:
  type: enabled
  budget_tokens: 10000
tools:
  - name: calculator
    description: Perform arithmetic calculations.
    input_schema:
      type: object
      properties:
        expression:
          type: string
          description: The math expression to evaluate.
      required:
        - expression
messages:
  - role: user
    content: "What do 12 boxes cost at $8 each?"
YAML
```

**Python, with the Anthropic SDK**

`calculator_tool` is a dictionary with the same `name`, `description` and `input_schema` as the YAML entry.

```python
import anthropic

client = anthropic.Anthropic()

response = client.beta.messages.create(
    model="claude-sonnet-4-6",
    max_tokens=16000,
    thinking={"type": "enabled", "budget_tokens": 10000},
    tools=[calculator_tool],
    messages=[{"role": "user", "content": "What do 12 boxes cost at $8 each?"}],
    betas=["interleaved-thinking-2025-05-14"],
)
```

**How the two line up.** The CLI's `beta:messages create` corresponds to `client.beta.messages.create`, and the `--beta` flag corresponds to the `betas` list. The remaining fields keep their names and values.

**Known limits**

- The header is deprecated on Claude Sonnet 4.6, the model that both scripts call. That model also supports `thinking: {"type": "adaptive"}`.
- Neither script sets `tool_choice`, so the default `{"type": "auto"}` applies. The only alternative in manual mode is `{"type": "none"}`.
- Swapping in a Claude 4.7 or later model returns a 400 error, because those models do not support manual extended thinking.